**Switch is on, so what should the approval request contain?**

Receiving a refresh token from a customer in Linked billing, a Claude Platform beta, depends on both an app setting and what you request. The setting is the **Offline access** switch on the app's **Permissions** tab, which does no more than make the `offline_access` scope available to ask for. You still have to request it when sending each customer to approve, and the scopes to ask for are `billing:attribution offline_access`.